An archive job that Johan maintains saves agent replies into a table with a unique key. Rows keep overwriting each other, and several replies from a single turn end up as one record.

Johan picked the wrong identifier. In the Python Agent SDK, the `AssistantMessage` dataclass for assistant responses carries two IDs with different jobs. `message_id` is the API message ID, and multiple messages from one turn share it. `uuid` is the unique message identifier within the session transcript.

```python
if isinstance(message, AssistantMessage):
    row_key = message.uuid          # unique within the session transcript
    group_key = message.message_id  # shared by multiple messages from one turn
```

Keying rows on `uuid` gives each message in a transcript its own record, and `message_id` works as a grouping column for messages that belong together. Both fields have the type `str | None` and default to `None`, so the job has to handle a missing value.